# Decision Record: Destructive Operations in Our Database-Backed Claude Memory

**Context.** Our application uses the Claude API memory tool (`memory_20250818`) and stores each `/memories` path as a database row. The tool is client-side. Claude only asks for file operations and our code executes all of them, which puts protection of the data on us. Three commands can destroy content, so each needed a ruling.

**Decision 1: `create` overwrites.** The command writes `file_text` to `path`. Its description tells Claude that it "creates or overwrites" a file, so calls on occupied paths are expected. The reference behavior is to answer `Error: File {path} already exists`, and replacing the content is also a valid choice. We chose to replace, and we reply `File created successfully at: {path}`.

**Decision 2: `rename` never overwrites.** Our leniency on `create` doesn't carry over. If a row already exists at `new_path`, it stays as it was and the handler returns `Error: The destination {new_path} already exists`. If nothing exists at `old_path`, the reply is `Error: The path {old_path} does not exist`.

**Decision 3: `delete` is recursive, except at the root.** A call on one file removes one row:

```json
{"command": "delete", "path": "/memories/old_file.txt"}
```

A call on a directory removes it along with everything beneath it, which for us means every row under that directory. The tool description tells Claude it cannot delete `/memories` itself, and we enforce the rule in code by rejecting any `delete` aimed at the root.

**Consequence.** Path validation runs before all three commands, so a path like `/memories/../../secrets.env` is refused.